**Q: Our pipeline creates Kubernetes Secrets on its own. Does the Claude apps gateway role on EKS still need permission to read Secrets Manager?**

It doesn't. The `claude-gateway-secrets-read` policy matters only when the gateway pods read AWS Secrets Manager themselves. The typical case is the Secrets Store CSI driver's AWS provider, which fetches secrets using the service account of the pod that mounts them, here the `gateway` account.

Since your Kubernetes Secrets are created another way, drop that policy. When you run `eksctl create iamserviceaccount`, leave out this line:

```bash
  --attach-policy-arn "$SECRETS_POLICY_ARN" \
```

Keep the `claude-gateway-bedrock-invoke` policy attached, because the role still supplies the gateway's credentials for Amazon Bedrock.